An online furniture store runs its customer-support agents on a self-hosted Claude Managed Agents server. The finance lead asks where the model calls go, and whether they could go through one of the company's cloud accounts.

The answer is the `inference.provider` setting. Its default, `anthropic`, sends model calls to the Claude API and authenticates with `ANTHROPIC_API_KEY`. Four other values redirect the calls:

| `inference.provider` | Destination | Credential |
| --- | --- | --- |
| `bedrock` | Amazon Bedrock | Your AWS credential |
| `vertex` | Claude Models on Google Cloud (Google managed) | Google Application Default Credentials |
| `foundry` | Microsoft Foundry | A Foundry API key, or Microsoft Entra ID |
| `gateway` | A model gateway that you run | A key or token that the gateway accepts |

The store has never touched the setting, so its calls currently reach the Claude API. Its cloud account is on AWS, which makes `bedrock` the value to choose.